**Worked example: calling `/screen` with and without criteria**

An analyst has installed the equity-research vertical plugin from anthropics/financial-services, Anthropic's GitHub repository of agents, skills and data connectors for financial-services workflows, and wants new names to research. The plugin's `/screen` slash command exists for this job: its stated purpose is to "Run a stock screen or generate investment ideas." The instructions that it gives Claude are kept in `plugins/vertical-plugins/equity-research/commands/screen.md`.

*Case 1: the analyst already knows the target.* The command takes screen criteria as its argument, so the analyst types them after the command name. Using the example from the command's own argument hint:

```
/screen undervalued midcap tech
```

Because criteria are present, the command directs Claude to use them.

*Case 2: the analyst has no criteria yet.* The command is entered alone:

```
/screen
```

With nothing to go on, Claude is instructed to ask what the analyst is looking for. The command lists the points to ask about as long/short, sector, style and theme.

*What both cases share.* Whether the criteria arrive as an argument or as answers to Claude's question, the core instruction is the same. Claude is told to load the `idea-generation` skill and to run quantitative screens or thematic sweeps, with the aim of surfacing new investment ideas.

*After the screen.* According to the repository's README, the agents in anthropics/financial-services do not make investment recommendations or execute transactions, and every output is staged for human sign-off. The README also makes users responsible for verifying outputs.